**"Monthly spend limit" shows a number that none of us entered**

*On Claude Models on Google Cloud (Anthropic managed). Also, I can't seem to cap the Default Workspace. Bug?*

Neither is a bug. **Monthly spend limit**, on the Claude Console's Spend limits page, is the setting that restricts your entire organization. Before anyone sets it, the field displays your usage tier's cap. For a tier without a cap, it reads **No limit set**. Enter your own value there to restrict organization-wide spend.

Workspace limits restrict a single workspace, and you can set one on every workspace apart from the Default Workspace. Either kind of limit needs at least one recipient for spend limit emails.